**Q: What can I pass as `file` when uploading to Claude's Files API in Python? I'm on the async client and would like to hand it a path.**

A path works. In the Anthropic Python SDK (0.124.0 or later), the `file` argument of `client.files.upload` takes three forms: a `(filename, content, content_type)` tuple, a `pathlib.Path` or any other `PathLike` object, or an open binary file object. With a path, the SDK reads the file for you, and that read is async-safe with `AsyncAnthropic`.

The three forms with the synchronous client:

```python
import anthropic
from pathlib import Path

client = anthropic.Anthropic()

client.files.upload(file=("report.pdf", open("report.pdf", "rb"), "application/pdf"))
client.files.upload(file=Path("report.pdf"))
client.files.upload(file=open("report.pdf", "rb"))
```

The tuple lets you state the filename and content type yourself.